**Converting a tool runner to streaming: which switches?**

*I have a working `toolRunner` in TypeScript that calls my functions for Claude. I'd like live output. What has to change?*

Two settings in two places. Give the beta tool runner of the Claude API TypeScript SDK `stream: true`, and set `eager_input_streaming: true` on the tool. Without the second, tool input is buffered and shows up in one burst.

```typescript
const getWeather = betaZodTool({
  name: "get_weather",
  description: "Get current weather for a location",
  inputSchema: z.object({ location: z.string() }),
  run: async ({ location }) => `72°F and sunny in ${location}`,
  eager_input_streaming: true,
});

const runner = client.beta.messages.toolRunner({
  model: "claude-opus-5-6",
  max_tokens: 64000,
  tools: [getWeather],
  messages: [{ role: "user", content: "Weather in Paris?" }],
  stream: true,
});
```

That option form needs `@anthropic-ai/sdk` 0.136.0 or later. Earlier releases use `{ ...betaZodTool({...}), eager_input_streaming: true }`.